**Q: So if I add Zoom users programmatically and want to know when their accounts change, I'd create the user and then listen for user events. Is that the pattern the Zoom plugin describes?**

Yes, that is the Users API → Webhooks skill chain. The Zoom plugin's webhooks subscriptions reference, in `partner-built/zoom-plugin` of Anthropic's knowledge-work-plugins repository, uses "skill chain" for workflows that combine webhooks with the REST API, and it describes this chain as creating a user and subscribing to user events. Its use case is user lifecycle tracking. The user events the reference lists are `user.created`, `user.updated`, `user.deleted`, `user.deactivated` and `user.activated`.